**Combining `--bg` with `--exec` or `--agent` in Claude Code**

The `--bg` flag (also `--background`) normally starts a Claude Code session as a background agent and returns immediately. Two companion flags change what it runs. Combined with `--exec`, it runs a shell command as a background job instead of a Claude session. Combined with `--agent`, it runs a specific subagent in the background. The `--bg` flag can't be combined with `-p`/`--print`.